An open-source maintainer suspects that her nightly review agent is slowly forgetting issues it raised weeks ago, although every run finishes cleanly and no error appears.

The evidence is in the `RESUME-LINK` line, which the Claude Cookbook's `scheduled_review.py` (Claude Agent SDK for Python) prints on every resumed run, that is, every run continuing the previous session. `same_session=True` together with a steady `recalled_findings` count, the number of earlier finding ids that came back, means continuity is working.

A gradual collapse of that count prints no marker at all, so she has to set a threshold on `recalled_findings` in her own alerting. A dropping count signals that it is time to reset the session by deleting `.last_review_session`.

An outright break is different. `RESUME-LINK-BROKEN` fires when the session was lost, the echo of the prior review was lost, or recall hit zero. It deserves an alert even though the exit code is 0, and by then the run has already saved a new baseline.